A volunteer treasurer at a community theater is writing down everything Claude can call when it builds apps for the box office. He has noted the calls for conversations and the calls for managing apps, and he wonders whether anything falls outside those two groups.

Three tools in the Caffeine connector for Claude do. Caffeine is an AI app builder that builds, deploys and hosts web apps, and besides its project tools and its `caffeine_chat_` tools, the connector offers:

```
caffeine_auth_status
caffeine_credit_usage
caffeine_local_setup
```

Going by the names, they concern authentication status, credit usage and local setup. The connector also carries a condition worth noting in his inventory, which is that a caffeine.ai account is required. These three, together with the project, workspace and chat tools, make up the tools Caffeine lists.